**`inference_data_privacy.transcripts_storage`**

`inference_data_privacy.transcripts_storage` is the Claude Admin API workspace field that sends Enterprise Frontier Safeguards (EFS, beta) Transcripts and Safety Cases to your own Google Cloud Storage bucket. Set it to type `external` with the same External Storage `id` that you give `inference_data_privacy.safeguards_storage`, and include it in the same attach request, `POST /v1/organizations/workspaces/{workspace_id}`. External Storage is Anthropic's record of your bucket. In the Claude Console, this field appears as **Safety Case and Transcript storage**.